**Why an invite can need a group scope: permissions in Claude Enterprise**

Developers are sometimes surprised that an Admin API key able to invite people cannot send every kind of invite. The reason lies in how groups carry roles.

A group in Claude Enterprise can have roles attached to it. The Python SDK lists groups with `client.beta.organization.rbac_groups.list(limit=20)`, which calls `GET /v1/organizations/rbac_groups` and requires the `read:rbac_groups` scope. A response looks like this:

```json
{
  "data": [
    {
      "type": "rbac_group",
      "id": "rbac_group_01UvWxYzAbCdEfGhIjKlMn",
      "name": "Engineering",
      "source_type": "direct",
      "role_ids": ["rbac_role_01CdEfGhIjKlMnOpQrStUv"],
      "created_at": "2026-03-18T10:01:42Z",
      "updated_at": "2026-05-02T08:55:09Z"
    }
  ],
  "has_more": false,
  "next_page": null
}
```

The `role_ids` array shows that Engineering has one role, identified by an `rbac_role_` ID. The list covers both `direct` groups and `scim` groups, which an identity provider manages, and `source_type` tells whether the API may modify a given group. The fields `has_more` and `next_page` concern paging.

An invite created with `POST /v1/organizations/invites` may name groups in `rbac_group_ids`, an optional list of `rbac_group_` IDs. The person joins those groups on accepting. Naming Engineering could therefore hand the newcomer the permissions of its role, and for that reason a non-empty list requires `write:rbac_groups` on top of `write:members`.

The invite's own `role` field has a separate condition. It accepts `user` or `managed`, and choosing `managed` demands `write:rbac_groups` even when no group is named. A key limited to `write:members` can thus send one kind of invite: `role: "user"` without groups.